**Where a prior authorization decision and its letter are saved**

A payer reviewer who wants the record of a finished prior authorization decision looks in `waypoints/decision.json`. The notice addressed to the healthcare provider is kept apart from it, in `outputs/notification_letter.txt` or a `.pdf` file of the same name. These two files, one final decision record and one provider notification, are the outputs created by the Decision & Notification subskill. That subskill is number 2 in the Prior Authorization Review skill, which Anthropic keeps in the anthropics/healthcare repository on GitHub to help payer professionals review providers' authorization requests.